Raj leads a small engineering team and has to justify spending a sprint on "checking steps" for their Claude data-import agent. His manager asks what the team gets in return.

The work Raj is proposing is environment inspection: giving Claude the means to observe the results of its actions. It improves four things. Progress tracking gets better, since Claude can gauge how close it is to completing a task. Error handling improves, because unexpected results can be detected and corrected. Quality assurance becomes possible, as output can be verified before a task is considered complete. Behavior also becomes adaptive, with Claude adjusting its approach based on what it observes. For the import agent, one concrete step is having Claude check each API response for the expected data, so that a surprising result gets noticed and corrected during the run.